**How do I stop Claude Cowork from doing more than I meant it to?**

State the limits in the prompt itself. Bounds can cover which files are in play, which records count and which actions are allowed:

- "Only the 3 most recently updated files in this folder."
- "Only contracts that closed in Q3."
- "Don't message anyone — draft only."

Naming bounds this way does two jobs in Claude Cowork. It narrows what Cowork is doing, and it gives you a clear line for spotting drift, meaning the task moving beyond what you asked for. If you said three files and Claude starts working on a fourth, or you said Q3 and a Q2 contract appears, you can tell that it has crossed the line.